**Who chooses the next step after a regulatory policy diff**

The choice of what to do after a regulation has been diffed against company policies stays with the lawyer. Claude's part is to lay out the available options as a next-steps decision tree, following the definition under `## Outputs` in the plugin's CLAUDE.md, and to end its response there. The tree itself is the deliverable, and selecting a branch is left to the attorney. This closing instruction belongs to policy-diff (`/regulatory-legal:policy-diff`), a skill in the regulatory-legal plugin that Anthropic publishes in its claude-for-legal GitHub repository.